**Lab exercise: build an hourly time series with curl**

Goal: pull 45 days of hourly token counts per model, oldest first, from Claude Platform's Usage and Cost Analytics API (beta), using a Console Admin API key. `$START` and `$END` hold the ends of the range.

```bash
curl --globoff \
  -H "x-api-key: $ANTHROPIC_API_KEY" \
  -H "anthropic-beta: analytics-usage-cost-2026-08-24" \
  "https://api.anthropic.com/v1/organizations/analytics/usage?starting_at=$START&ending_at=$END&time_bucket_width=1h&group_by[]=model&order_by=time&order=asc&limit=1000"
```

**Step 1: cut the range.** One request may span 31 days, so 45 days become two windows, for example 31 and 14. With `1m` buckets the ceiling would drop to 24 hours. `starting_at` is never optional, and `ending_at` is required here because a bucket width is set.

**Step 2: check the curl extras.** `--globoff` is there for the square brackets in `group_by[]`. The `anthropic-beta` header belongs on every request, including each later page.

**Step 3: confirm the order.** Rows are ranked by `order_by`, biggest first. `order_by=time` together with a bucket width turns the result into a time series. On its own it leads with the most recent bucket, which is why `order=asc` is present.

**Step 4: page through each window.** While the response has `has_more` set to true, send the same URL again with `&page=` and the `next_page` value appended. No other parameter changes.

**Step 5: handle a refresh.** An HTTP 410 means the data refreshed and your cursor expired. Return to the first page of that window and read it again.